**Questions and Answers: The Limits on Estate Insights and Tax Data in the Estate & Tax Brief**

*What is the skill in question?*
It is `estate-and-tax-brief`, one of the workflows in Anthropic's Claude for Financial Advisors plugin for Claude Cowork. It instructs Claude to prepare a meeting-ready brief on a client household, drawing estate and tax data from an estate platform such as Wealth.com.

*Does the brief amount to a legal review of the client's documents?*
No. Wealth.com records estate insights for each document, noting problems such as a document that is not executed, is unsigned or has missing pages. The skill has Claude present these as observations for discussion, not findings or a legal review, with a note that re-examination of the documents can change them.

*Which tax data appears?*
Step 3, the Prior-Year Tax Look-Back, brings in two things. One is a look-back report of the filed year's actuals, covering filing status, AGI (adjusted gross income), taxable income, federal and state income tax, capital gains, dividends and deductions. The other is that year's tax constants: federal and state bracket tables and any further constant the report carries, for instance a standard deduction or capital-gains breakpoints.

*Can an effective tax rate be shown alone?*
It cannot. Each one must come with the tax dollars and the income amount that produced it, which lets the advisor redo the arithmetic.

*Is there a look-back report for a trust or a will?*
There is none. The report exists for filed tax returns only, and the skill tells Claude not to request one against a trust, will or other estate document.

*Does the tax material recommend anything?*
It does not. It gives the advisor context on what the household's tax picture actually looked like, for use in the estate conversation. It is neither a tax plan nor a recommendation, and the skill places tax strategy out of scope.